**`exec docker run --rm` in `spawn.sh`**

`exec docker run --rm` ends the example spawn script for Claude Managed Agents (beta) and starts the session's self-hosted sandbox. It forwards five variables. `ANTHROPIC_ENVIRONMENT_KEY` isn't one of them: the key remains on the host, and the worker authenticates with the work item's secret. Any launcher that you use instead must pass the same five and not the script's whole environment.

```bash
exec docker run --rm \
  -e ANTHROPIC_SESSION_ID -e ANTHROPIC_WORK_ID \
  -e ANTHROPIC_ENVIRONMENT_ID -e ANTHROPIC_BASE_URL \
  -e ANTHROPIC_WORK_SECRET \
  -v "/host/outputs/$ANTHROPIC_SESSION_ID":/workspace \
  your-image
```